**MCP Tasks: platform availability**

MCP Tasks on Claude Managed Agents is in beta on three platforms, as of Anthropic's announcement on December 9, 2026: the Claude API, Claude Platform on AWS, and Claude Models on Google Cloud (Anthropic managed). The beta applies to eligible models. The feature lets an MCP server run a long call as a background job for up to 24 hours.